In his first week at an architecture firm that uses Claude on a Team plan, Hiro keeps messaging coworkers to ask which company-wide abilities have been set up in Claude, and each person gives him a different partial list.

The full list is in the "Your organization" tab of Claude's Skills directory. On Team and Enterprise plans, this tab lists the skills available to the entire organization. Two kinds appear there: skills that owners have provisioned centrally, and skills that colleagues have published to the organization.

Hiro opens the Skills directory by going to Customize > Skills, clicking the "+" button, and choosing "Browse skills," then views the "Your organization" tab. A skill that a colleague shared with him directly won't be in the directory, because those go straight to his skills list.